To turn off a shortcut that Claude Code binds by default, list its keystroke in the keybindings file and give it no action by writing `null`. A single keystroke and a chord (several keystrokes pressed in sequence) are removed in the same way. The block below, for the main chat input's `Chat` context, removes the Ctrl+S shortcut and the default Ctrl+X Ctrl+E chord:

```json
{
  "bindings": [
    {
      "context": "Chat",
      "bindings": {
        "ctrl+s": null,
        "ctrl+x ctrl+e": null
      }
    }
  ]
}
```